**The orchestrator strategy on the Claude Platform**

In the orchestrator strategy, a frontier model runs the main loop, hands bulk work to lower-cost worker models called subagents, and combines their results. You build one with multiagent orchestration in Claude Managed Agents, where you configure an orchestrator agent and the subagents it can call, and give each agent its own model.

The pattern has a narrow record of success. Anthropic measured it ahead in just two situations. The first was routine work with a long cost tail, tested on an easy slice of the BrowseComp benchmark with earlier models. The second was work too large for one context window, tested on an internal defect-search benchmark.

Outside those cases the simpler setup won. When the work forms a single dependent chain, or fits in one context and has no long cost tail, running the orchestrator's model by itself at lower effort did better in every case measured on earlier models. Those cases were the harder BrowseComp set and DeepWideSearch, and independent external work reports the same pattern.

The two winning cases are not equally well supported. The cost-tail result covers only problems that the delegated configuration got right in every run. A team with this kind of workload should therefore measure it first, and should check accuracy along with cost.

For oversized work, divide the job into parts and assign one session or one subagent to each. On the defect-search benchmark, Claude Opus 5.5 directing Claude Sonnet 5.5 subagents scored about the same as one Claude Opus 5.5 session per part at its default effort, and it cost about a third less. Swapping Claude Fable 5.2 into the orchestrator seat raised cost by 19% and left the score about the same.